**Keeping large tool results away from Claude**

Large tool results inflate an agent's bill because Claude has to read them as input tokens on every later request. One way around that is to let a script receive the results instead. Claude writes the script, the code execution tool executes it inside a container, the script calls your tools and processes what they return, and only its printed output is passed to Claude. This approach is called programmatic tool calling. It isn't supported on Claude Haiku 4.5, and it is available through the Claude API, Claude Platform on AWS and Anthropic-hosted Microsoft Foundry deployments.